**Once I enable the Files API on self-hosted Managed Agents, does it match the hosted version?**

*Uploads fail on our new server right now. I assume it's one setting and then everything file-related works?*

The setting fixes uploads, but limits remain. On a self-hosted Claude Managed Agents server the Files API is off after installation, and you can't upload files until you set it up.

Even after setup:

- Clients can't download the files that were uploaded.
- Workers that you start yourself don't get files.
- On Kubernetes, sandboxes get files only after you also turn on copying.

If you run on Kubernetes, plan for two steps: set up the Files API, then turn on copying. Client code that fetches an upload back from the server won't work.